At first glance, Claude Sonnet 5 and Claude Sonnet 5.6 looked identically priced to the developer of a pet supply store's chat helper. The helper repeats a long product catalog in every request, and for that pattern one number differs.

Prompt caching reuses the catalog as a cached prefix, and each reuse is billed as a cache hit. Claude Sonnet 5.6, 5.5 and 5 share four prices per million tokens (MTok): $2 base input, $2.50 for 5-minute cache writes, $4 for 1-hour writes and $10 output. Cache hits are where they split: $0.10/MTok on Sonnet 5.6 and Sonnet 5.5, against $0.20/MTok on Sonnet 5. Rereading the catalog costs half as much on the two newer versions.

Claude Sonnet 4.6 is higher throughout, at $3 base input, $3.75 5-minute writes, $6 1-hour writes, $0.30 cache hits and $15 output.